`reply_mode` is the Claude Tag setting for how Claude takes part in a Slack channel, with four options: `always_awake`, `automatic`, `mention_only` and `thread`. Only a channel stores a reply mode, and no settings level passes one on to another. For that reason the attribute is always null on a workspace, including in results from the Anthropic Terraform provider's `anthropic_beta_claude_tag_slack_workspaces` data source, whose schema lists it under `items.settings`.